**The "[journal] write failed" message**

"[journal] write failed" appears on stderr when an `OSError` interrupts a save to the journal, the JSON file of subagent results in Anthropic's Python orchestration mode example for the Claude API. Printing it is the only consequence: `journaled` goes on to return the result it just computed. Reading is equally tolerant, since `_load_journal` gives back `{}` if the file cannot be opened or does not hold valid JSON.

```python
try:
    with _journal_lock:
        journal = _load_journal()
        journal[key] = result
        temp = f"{JOURNAL_PATH}.tmp"
        with open(temp, "w") as file:
            json.dump(journal, file)
        os.replace(temp, JOURNAL_PATH)
except OSError as error:
    print(f"[journal] write failed: {error}", file=sys.stderr)
return result
```